`billing:master`, described as "View and manage sub account's billing info", stands alone in the Billing category of the classic OAuth scopes reference in the Zoom plugin (Anthropic's knowledge-work-plugins repository). Its plan-related APIs are "Subscribe an account to a plan", "Subscribe subaccount to an additional plan", "Update a base plan", "Cancel a base plan", "Update an account's additional plan", "Cancel additional plans", "Get account plan information" and "Get plan usage".